A support lead at a small software company has just installed an assistant for her team and wonders whether she must spend the afternoon wiring things up before anyone can sort a ticket. She installed Anthropic's Customer Support plugin from the knowledge-work-plugins GitHub repository:

```
claude plugin marketplace add anthropics/knowledge-work-plugins
claude plugin install customer-support@knowledge-work-plugins
```

No afternoon of setup is required. The plugin works out of the box with its included MCP connections, the links to outside tools that ship with it: Slack, Intercom, HubSpot, Guru, Notion, Atlassian and Microsoft 365. Her team can start with commands such as `/triage` right away. For the richest experience, the plugin's README says to connect additional data sources, and the place to do that is her Claude settings.